An event-catering company's assistant reaches a booking calendar through an MCP server, and each regional office has its own login. The developer has considered making one copy of the assistant per office just to carry the different credentials.

Claude Managed Agents separates these two things. MCP servers are part of the agent, the persisted, versioned object created with `POST /v1/agents`. Vault IDs, which are references to MCP credentials, belong to the session, alongside its resources (files, repos, memory stores) and its conversation (the event stream in and out). One agent can therefore be referenced by every office's sessions, and each session carries the vault IDs for that office's credentials.

The developer sets `vault_ids` when creating the session at `/v1/sessions`. The field is create-only, and update requests that set it are rejected, so the office has to be known before the session starts.